The CLAUDE.md of anthropics/claude-agent-sdk-typescript ends its security hardening guidance for GitHub Actions with two rules for Claude Code and other coding agents. Each workflow's `permissions:` block is to be kept minimal. Tokens and environment variables are never to be printed in workflow logs. Both rules come in addition to the file's three protections for jobs that call Claude.